`vertex-raw-predict` is one of the values of `inference.gateway.format` on a self-hosted Claude Managed Agents server with `inference.provider: gateway`. It places a rule on `inference.gateway.url`: the URL has to end in `/{model}:rawPredict`, and `{model}` marks where the model ID goes. Streaming defaults to `false` for this format. With `inference.gateway.streaming: true`, the server sends the streamed call to the same URL with `:streamRawPredict` substituted for `:rawPredict`.

```yaml
inference:
  provider: gateway
  gateway:
    format: vertex-raw-predict
    url: "https://gateway.example.com/models/{model}:rawPredict"
    streaming: true
```

The configured URL still says `:rawPredict`, even with streaming on.